Someone tired of copying passages out of a Google Doc, getting them reworked by Claude, and pasting them in again can skip the round trip. Anthropic offers a sidebar for Docs, Sheets, and Slides in which Claude sees the open file and makes drafting, analysis, restructuring, and restyling changes right in it. That sidebar extension is called Claude for Google Workspace, and it is a beta feature of the Pro, Max, Ultra, Team, and Enterprise plans.